**First few turns of Anthropic's sample car insurance chat with Claude: what happens?**

The example in Anthropic's customer support agent guide opens in three steps:

1. The customer initiates the support chat, and Claude warmly greets them and starts the conversation.
2. The customer asks about insurance for their new electric car, and Claude provides relevant information about electric vehicle coverage.
3. The customer asks about needs unique to electric vehicle insurance, and Claude responds with accurate, informative answers and provides links to the sources.

These turns belong to an outline of an ideal interaction, written before building. It describes the behavior you want from Claude, and you write an equivalent for your own support use case.